Renaming a Claude Managed Agents session, or altering its configuration, changes the session's properties, and the webhook that reports this is `session.updated`. Progress in outcome evaluation has its own notification in the Managed Agents beta, scoped to one iteration at a time: when the evaluation of an iteration finishes, subscribers receive `session.outcome_evaluation_ended`.